**Single-inflow swaps in the tres-asc845-swap-reprice-skill**

The tres-asc845-swap-reprice-skill in the TRES Finance plugin for Claude Code sets the new fiat value directly when a swap has just one inflow, the leg for the asset received. With one outflow, the inflow takes that outflow's value:

```
inflow.newFiatValue = outflow.fiatValue
```

With many outflows, it takes their combined value instead:

```
inflow.newFiatValue = sum(outflow.fiatValue for each outflow)
```